**`event` lines in `mcpdo events/stream`**

Each `event` line written by `mcpdo events/stream` reports whether the payload matched the schema of its event type. The status is `valid`, `invalid` with a `payloadError`, or `unchecked`. Payloads are untrusted and are printed only as JSON.

```bash
mcpdo @my-server events/stream incident.created
```

`mcpdo`, the experimental MCP Inspector connection client, gets payload validation, de-duplication by `eventId` and reconnection from the last cursor from the same subscription engine that the Inspector's TUI and web client use. Streaming requires the Events extension on a modern connection (2026-07-28 or later).